# How to send Claude Code telemetry to a local gRPC collector

Claude Code exports usage data through OpenTelemetry (OTel): metrics as time series, and events through the logs protocol. These steps point both signals at one OTLP collector.

1. **Switch collection on.** `CLAUDE_CODE_ENABLE_TELEMETRY=1` is required.
2. **Pick exporters.** `OTEL_METRICS_EXPORTER` takes `console`, `otlp`, `prometheus` or `none`. `OTEL_LOGS_EXPORTER` takes `console`, `otlp` or `none`. Each accepts a comma-separated list, and `none` turns that signal off.
3. **Name the collector.** `OTEL_EXPORTER_OTLP_ENDPOINT` is the address for all signals.
4. **State the protocol.** `OTEL_EXPORTER_OTLP_PROTOCOL` also covers all signals and accepts `grpc`, `http/json` or `http/protobuf`. From Claude Code v2.1.323, a valid `http://` or `https://` endpoint defaults to `http/protobuf`. A gRPC collector at `http://localhost:4317` therefore needs `grpc` written out.
5. **Authenticate if the collector requires it.** Put the headers in `OTEL_EXPORTER_OTLP_HEADERS`. Any headers you add later through `OTEL_EXPORTER_OTLP_METRICS_HEADERS` or `OTEL_EXPORTER_OTLP_LOGS_HEADERS` are merged with these and do not replace them.
6. **Shorten the wait while testing.** `OTEL_METRIC_EXPORT_INTERVAL` defaults to 60000 milliseconds and `OTEL_LOGS_EXPORT_INTERVAL` to 5000. Lower them for debugging and reset them for production.

```bash
export CLAUDE_CODE_ENABLE_TELEMETRY=1
export OTEL_METRICS_EXPORTER=otlp,console
export OTEL_LOGS_EXPORTER=otlp
export OTEL_EXPORTER_OTLP_ENDPOINT=http://localhost:4317
export OTEL_EXPORTER_OTLP_PROTOCOL=grpc
export OTEL_EXPORTER_OTLP_HEADERS="Authorization=Bearer token"
export OTEL_METRIC_EXPORT_INTERVAL=5000
export OTEL_LOGS_EXPORT_INTERVAL=1000
claude
```

To confirm the result, look in the backend for the `claude_code.session.count` metric, which Claude Code emits when a session starts. One exception applies to steps 3 and 4: terminal sessions that get their collector from the Enterprise Admin Console's **OTLP endpoint** field don't follow your endpoint or protocol variables.